The actor on a published Claude Design artifact is not always the project's owner. In the Claude Compliance API activity feed (`GET /v1/compliance/activities`), a `design_project_artifact_published` entry can result from a migration run, and in that case `actor` identifies the member who started the run. Such entries are recognizable by an ID like "dsmg_01HX..." in `design_systems_migration_id`. Artifacts that no migration run published leave that optional field out.